An Electron app may initialize the Zoom Meeting SDK successfully and still be unable to join a meeting. Three things are worth examining in that situation: whether the authentication callback succeeded before the join was attempted, whether the meeting number and passcode are in a valid format, and, for the start flow, whether the role and host-specific fields are right. This advice comes from the "Common Issues" page of the Zoom plugin for Claude, under the heading "SDK initializes but join fails".